After a late evening of edits, a hobbyist programmer who works days as a pharmacist looks at her patch and sees uneven indentation and mixed quote styles. She would rather not tidy each line by hand before sending it to the project.

The project is anthropics/anthropic-sdk-typescript, home of the Anthropic SDK for TypeScript, and it uses two tools, prettier and eslint, to format its code. The repository's CONTRIBUTING.md gives a command for each job. To lint, which means checking the code for issues:

```sh
$ pnpm lint
```

To format the code and fix all lint issues automatically:

```sh
$ pnpm fix
```

For her messy patch, `pnpm fix` is the command that does the cleanup. She can run `pnpm lint` whenever she wants to check the code.